How interactions affect users' overall experience over time is tracked alongside customer satisfaction in one company's approach to measuring voice AI. The approach treats user wellbeing as the lens for judging impact and asks customers to go past traditional metrics. Anthropic's customer case study attributes this practice to Hume AI.